**Do I generate a new environment key by hand?**

*After restoring our self-hosted Claude Managed Agents database on Kubernetes, the environment Job logs `Secret {namespace}/{name} records key {key}`. How do I mint a replacement?*

Helm does it for you. That log line confirms that the environment's key is missing from the restored database, as happens with a key created after the backup. Delete the Secret, taking the namespace and name from the line:

```bash
kubectl -n <namespace> delete secret <name>
```

Then run the server's `helm upgrade` once more. It recreates the deleted Secret with a new environment key.

This fix is tied to that specific message. If the Job's log shows any other error, leave the Secret in place and resolve that error instead.